**Minimum steps to get the Claude SDK's tool runner going?**

There are three. First, write each tool as a function. Second, hand the list of those tools to the tool runner method, which in the Anthropic Python SDK is the beta method `client.beta.messages.tool_runner()`. Third, collect the final message after the loop has finished. The runner is the SDK feature that performs the call-tools-and-continue loop on your behalf. A short Python version:

```python
import json

import anthropic
from anthropic import beta_tool

client = anthropic.Anthropic()


@beta_tool
def list_calendar_events(date: str) -> str:
    """List all calendar events on a given date.

    Args:
        date: Date in YYYY-MM-DD format.
    """
    return json.dumps({"events": []})


final_message = client.beta.messages.tool_runner(
    model="claude-opus-5-6",
    max_tokens=1024,
    tools=[list_calendar_events],
    messages=[{"role": "user", "content": "What do I have on March 30, 2026?"}],
).until_done()
```